Assuming that every file reaching Claude has been screened would be a mistake, even in a Claude Enterprise organization that has **Check files** turned on. The screening applies to some of the files that members upload on claude.ai, and it doesn't cover every upload or every way that content reaches Claude. For the files it does cover, the organization's AI security server (its own or its security vendor's HTTPS service) gives an allow or deny verdict. This capability is called file checks, a beta feature of Inference hooks.